# Recipe: bring back an instruction and effort level after Claude compaction

**Use this when** a conversation on a preserved-thinking model such as `claude-sonnet-5-6` has been compacted (beta header `compact-2026-09-04`) and an earlier mid-conversation system message, meaning a `role: "system"` entry in `messages`, was among the summarized turns. Its text instruction and per-message effort level no longer apply.

**Approach.** Leave the `system` and `tools` parameters alone and append the change to `messages`. That route works for new instructions and for changes to the available tools.

**Assembly in Python.** Each variable holds entries your code has already built: the compaction block, the turns kept after it, the user's new message and the restating system message.

```python
messages = [
    compaction_block_entry,   # 1
    *kept_turns,              # 2, may be empty
    new_user_message,         # 3
    restated_system_message,  # 4, role: "system"
]
```

**On subsequent requests**, these entries stay exactly as sent, and fresh turns go after entry 4.

**Pitfalls**

- Placing the system message ahead of the kept turns, or in the middle of them, invalidates each kept thinking block that comes after it.
- Tidying `kept_turns` is also harmful. They must be sent as stored and must pick up right where the summarized messages ended: nothing skipped, nothing inserted, and no summarized message repeated.

**Variation for tools.** A tool change can be restated in the same position, but it can also carry over without that. Send `inline-tools-2026-09-15` as a beta header on the compaction request, and the block records the change in `tool_changes`. Return the block unmodified and keep that header on every request that includes it.